Which gets created first in Claude Managed Agents, the agent or the session? The agent, every time. A session refers to an existing agent by ID, and that ID comes from the response to the agent creation call. Under the `managed-agents-2026-04-01` beta, a raw HTTP client therefore orders its two requests like this:

1. `POST /v1/agents` returns `{ "id": "agent_abc123", ... }`.
2. `POST /v1/sessions` names `agent_abc123` and returns `{ "id": "sesn_abc123", ... }`.